The Claude Console's Cost page (`platform.claude.com/spending/cost`) tracks spend on the Claude API. An application's monthly cost depends mainly on two things, the model chosen and how often the application runs, so those are the first factors to examine when the figures on the page climb. Checking it alongside Claude API pricing helps an organization use the monthly credits from a Claude Max, Ultra, or Team plan efficiently.